How many AWS IAM actions must a policy deny to stop all webhook writes on Claude Platform on AWS? Four, one for each kind of change. Creating a webhook (`POST /v1/webhooks`) is `CreateWebhook`, editing one (`POST /v1/webhooks/{id}`) is `UpdateWebhook`, removing one (`DELETE /v1/webhooks/{id}`) is `DeleteWebhook`, and regenerating its signing secret is `RotateWebhookSecret`. Leaving any of them out of the deny leaves that write route unblocked. Viewing webhooks is separate: `GET /v1/webhooks` needs `ListWebhooks` and fetching a single webhook needs `GetWebhook`. All six names carry the `aws-external-anthropic:` prefix.